A system message in the Claude API is followed by Claude as the developer's own instruction. Untrusted text that other people can edit, such as a shared `AGENTS.md`, a `CLAUDE.md` or stored memory, is therefore kept out of it. The same text also stays out of the text of user messages and, in new conversations, out of the top-level `system` field. It belongs in a `tool_result` block. Moving it there is a safety fix, and new conversations should use that form from the start; conversations already running need separate handling, because the move is an edit to their history.